Marta runs the data pipeline at a small publishing house. A colleague set up several bulk jobs that send book descriptions to Claude, then went on leave. Marta needs to see which jobs exist and which one was submitted last, and she has no record of them.

The Claude API calls each of these bulk jobs a Message Batch, which is a batch of Message creation requests sent together. The List Message Batches endpoint shows them to her:

```
GET /v1/messages/batches
```

This endpoint lists all Message Batches within a Workspace, so Marta's request covers every batch in her team's Workspace, including the ones her colleague created there. The ordering answers her second question. The most recently created batches are returned first, so the first entry in the list is the batch that was created last, and older batches follow it.